# Telemetry Destinations and How the Claude API Updates Them

A telemetry destination is the Claude API object that describes where OpenTelemetry spans are exported. It is represented as `BetaTelemetryDestination`, with `type` set to `telemetry_destination`, and it belongs to an organization. Four things make it up: an OTLP/HTTP endpoint, the request headers sent with every delivery to that endpoint, what the exported spans contain, and which workspaces it covers. A workspace's spans go to every enabled destination that covers the workspace, so two enabled destinations covering the same workspace both receive its spans.

An existing destination is changed through the beta endpoint Update a Telemetry Destination:

```
POST /v1/organizations/telemetry_destinations/{destination_id}
```

The path parameter `destination_id` is the destination's ID, in the form `tdst_...`. The endpoint can change the destination's settings, its state, or the workspaces it covers.

The body accepts `display_name`, `endpoint_url`, `headers`, `state`, `traces` and `workspaces`, and at least one field has to be sent. Updates are partial: a field left out keeps its stored value. The registered headers are the exception, because a change of the endpoint's hostname or port removes them.

Coverage is changed with `workspaces`, which takes the new scope in the same form as when a destination is created. While the destination's list holds more than 750 workspaces, the API refuses an update that changes the scope's type or sends `workspace_ids`.

On success the API returns the destination object:

| Field | Nested fields |
|---|---|
| `id`, `type`, `created_at`, `updated_at` | |
| `display_name`, `endpoint_url`, `header_names` | |
| `state`, `workspaces` | `type` |
| `traces` | `content_mode`, `enabled`, `endpoint_url`, `max_content_bytes` |
| `delivery_health.traces` | `last_error`, `last_error_at`, `last_success_at` |